"Forgot my password" is the most common email in the inbox of a solo developer who runs a chess-study site. She knows from conversations with her players that many of them use Claude every day, and she would like them to get in with an account they already have.

The feature for this is Signing in with Claude, which is powered by Claude Platform OAuth. It covers both moments that matter to her: a new player can sign up for the site with a Claude account, and a returning player can log in with it. She starts by setting up an OAuth app, her product's registration with Anthropic, for sign-in.

Claude Platform OAuth is in beta. Endpoints, parameters, and behavior can change, and it might not be suitable for production use.